Can people outside the company prompt the model in a product that the company built on Claude? That question, plus whether outsiders use such a product at all, goes to the Product team, which also provides a link and a short description. Cloud admins gather IDs for other Claude organizations and for the AWS accounts, Google Cloud projects (by project number) and Azure subscriptions that use Claude. Anthropic collects these answers in the Verification Portal application that a software vendor's link opens for zero data retention or Enterprise Frontier Safeguards (beta).